**Q: We're moving our `ant` scripts over to Claude Models on Google Cloud (Anthropic managed). They set `--workspace-id` and `--base-url` today. What changes?**

Those two flags get replaced. For Claude Models on Google Cloud (Anthropic managed), the `ant` CLI has a dedicated group of global flags, and you use them instead of `--workspace-id` and `--base-url`. There are four:

- `--google-cloud-project`
- `--google-cloud-workspace-id`
- `--google-cloud-location`
- `--google-cloud-base-url`

So when you update the scripts, remove `--workspace-id` (which sends the `anthropic-workspace-id` header for organization-scoped API keys) and `--base-url` (which overrides the API base URL), and put your project, workspace, location and base URL settings in the `--google-cloud-*` flags.